**Q: A colleague told me Zoom's headless Linux sample already shows a transcription service and Anthropic AI wired in. True?**

Your colleague is right. According to the Zoom plugin's `meeting-sdk/linux` skill, Zoom's official Headless Sample for the Meeting SDK on Linux demonstrates AssemblyAI integration, Anthropic AI and production-ready config management. The skill describes it as a modern TOML-based sample with a CLI and Docker Compose, in contrast to the Raw Recording Sample, which takes a traditional C++ approach with `config.txt`. You can find it in the GitHub repository zoom/meetingsdk-headless-linux-sample, at https://github.com/zoom/meetingsdk-headless-linux-sample.